Priya leads a small web team and wants her plugin to check every file Claude writes against the team's coding standards, and to load project notes whenever a session begins. The create-cowork-plugin skill, part of the cowork-plugin-management plugin in Anthropic's knowledge-work-plugins repository, shows both in its component-schemas reference. Hooks, which are actions tied to events, live in `hooks/hooks.json`. The file is a JSON object keyed by event name, and each event holds an array of entries with a `matcher` string and a `hooks` array:

```json
{
  "PreToolUse": [
    {
      "matcher": "Write|Edit",
      "hooks": [
        {
          "type": "prompt",
          "prompt": "Check that this file write follows project coding standards. If it violates standards, explain why and block.",
          "timeout": 30
        }
      ]
    }
  ],
  "SessionStart": [
    {
      "matcher": "",
      "hooks": [
        {
          "type": "command",
          "command": "cat ${CLAUDE_PLUGIN_ROOT}/context/project-context.md",
          "timeout": 10
        }
      ]
    }
  ]
}
```

`PreToolUse` fires before a tool call executes, and `SessionStart` fires when a session begins. The second entry leaves its matcher empty.